**Delegating and reading: two ways Claude uses the Revnu connector**

Claude's Revnu connector supports two kinds of activity. In the first, Claude hands go-to-market (GTM) work to Revnu, an AI growth agent that, by its listing's account, works like a growth hire or a marketing team for a business. In the second, Claude reads the user's Revnu account.

**When new work is needed, Claude delegates.** The jobs that Revnu accepts fall into several areas:

- *Direction:* growth and marketing strategy, together with positioning, messaging and pricing.
- *Research:* studies of the market and of competitors, and research on potential customers.
- *Search:* SEO (search engine optimization) and content marketing, plus AEO and GEO (answer engine and generative engine optimization), whose purpose according to the listing is getting a business cited in ChatGPT, Claude and Google AI answers.
- *Publishing and promotion:* blog posts, social media posts, ad campaigns on Google and Meta, and product launches.
- *Existing customers:* follow-ups, retention and upsell.

**When the question is about what already exists, Claude reads the account.** It can browse the user's leads, pipeline and results, and it can check which items are waiting for the user's review. Existing workflows are also within reach: Claude can list them, pause them or delete them.

A user who wants a competitor analysis or a new Meta campaign is asking for the first kind of activity. A user who wants to look over the pipeline or pause a workflow is asking for the second.